**Q: Besides counting lines of code, what do teams track to see whether agentic coding is paying off?**

Anthropic's article "How to scale agentic coding across your engineering organization" lists six indicators that teams track:

- Sprint throughput
- Task completion time
- Migration velocity
- Developer satisfaction
- Onboarding duration
- Cross-functional efficiency

Teams look to these because, in the article's view, lines of code written captures activity but not necessarily value. The six span delivery speed, the time taken to modernize legacy systems, how engineers feel about their work, how fast new hires become productive, and how much other teams depend on dedicated engineering support.